**A held plugin version may never go live**

A failed scan can stop a waiting plugin version in Claude Enterprise from ever reaching members, and so can an upload that cancels the wait. For that reason, a Plugins API job must not loop until `served_version_id` (what members get) catches up with `latest_version_id` (the newest version). When a waiting version does go live, it normally does so with no one selecting it. With content scanning on, the requirement is that the version's `content_scan` reads `completed` with either `pass` or `warn`.